Before moving a slow step out of a Rust event loop for Claude Managed Agents (beta), ask whether the step blocks. An approval function that holds its thread until someone types an answer does:

```rust
let allowed = approve(&call.name, &call.input); // your own function, blocking here
```

The aim is for the loop to continue reading the session's event stream during the wait. Slow tools and approvals normally move into `tokio::spawn` for that purpose, but blocking ones like this belong in `spawn_blocking`.